# How to test for parallel tool calls with the Python SDK

This procedure checks whether Claude Opus 5.6 (`claude-opus-5-6`) issues several tool calls in one response, a Claude API behavior called parallel tool use. Set `ANTHROPIC_API_KEY` in the environment first.

**1. Ask something that needs independent calls.** Weather and local time for two cities works well. Here `tools` holds your definitions of `get_weather` and `get_time`.

```python
client = Anthropic()
messages = [{
    "role": "user",
    "content": "What's the weather in SF and NYC, and what time is it there?",
}]
response = client.messages.create(
    model="claude-opus-5-6", max_tokens=1024, messages=messages, tools=tools
)
```

**2. Count the calls.** Every call is a content block of type `tool_use`, and more than one block means the calls were parallel.

```python
tool_uses = [block for block in response.content if block.type == "tool_use"]
print(len(tool_uses) > 1)
```

**3. Build one result per call.** `run_tool` stands for your own function that executes the tool.

```python
tool_results = []
for tool_use in tool_uses:
    result = run_tool(tool_use.name, tool_use.input)
    tool_results.append(
        {"type": "tool_result", "tool_use_id": tool_use.id, "content": result}
    )
```

**4. Extend the history and ask again with the same tools.**

```python
messages.extend([
    {"role": "assistant", "content": response.content},
    {"role": "user", "content": tool_results},
])
final_response = client.messages.create(
    model="claude-opus-5-6", max_tokens=1024, messages=messages, tools=tools
)
```

Step 4 satisfies the two formatting rules that keep parallelism working. All results sit in a single user message, and no text content appears ahead of the `tool_result` blocks in it. If you add text to that message, place it after the last result.